**Connecting an Anthropic LLM to a LlamaIndex image-extraction program**

To have an Anthropic model do the image reading in a LlamaIndex structured-output program, a Python developer first constructs the LLM object and then hands it to the program. The March 8, 2024 Claude Cookbook multi-modal notebook constructs it as `AnthropicMultiModal(max_tokens=300)`, so the value 300 is set on the LLM instance itself. When `MultiModalLLMCompletionProgram.from_defaults` builds the program, the keyword that accepts this instance is `multi_modal_llm`.

```python
anthropic_mm_llm = AnthropicMultiModal(max_tokens=300)
llm_program = MultiModalLLMCompletionProgram.from_defaults(
    output_cls=TickerList,                    # Pydantic schema
    image_documents=image_documents,          # images
    prompt_template_str=prompt_template_str,  # prompt
    multi_modal_llm=anthropic_mm_llm,         # the Anthropic LLM
    verbose=True,
)
```